**Questions and Answers for Someone Considering the Fathom Plugin for Claude**

*What kind of work is the Fathom plugin aimed at?*

It is aimed at work that depends on the content of past meetings. The Fathom listing in the Claude marketplace on claude.com describes a user who wants to ask questions about their calls, or to produce deliverables that are based on what was actually said in them. To support that, the plugin opens up the user's meeting summaries, transcripts and action items.

*Which chores does it claim to remove?*

The listing names two. A user no longer has to copy and paste meeting summaries, and the user no longer has to switch context. Its wording is "No copy-pasting summaries. No context switching."

*Does it promise anything about results?*

Yes. The Fathom listing ends its description with "Just better outputs, faster." That sentence is the listing's own claim about quality and speed.

*How many tools come with the plugin, and what are they called?*

There are seven. Four have meetings in their names: `list_meetings`, `search_meetings`, `get_meeting_summary` and `get_meeting_transcript`. The remaining three are `get_identity`, `list_teams` and `find_person`.

*Which tool names match the summaries and transcripts that the listing mentions?*

The word "summary" appears in `get_meeting_summary`, and the word "transcript" appears in `get_meeting_transcript`.